**Reviewing a colleague's Ruby PR for Claude Managed Agents, I noticed that the session gets both a vault and a GitHub token. That looks redundant to me. Should one of them be removed?**

Keep both, since they are two credentials with two homes. The vault, a store of credentials attached through `vault_ids: [vault.id]`, holds the credential for the GitHub MCP server. The token for the mounted repository lives in the `authorization_token` field of the `github_repository` resource. A single `client.beta.sessions.create` call passes `vault_ids:` and `resources:` together, next to `agent:`, `environment_id:` and `async_tools:`.

```ruby
session = client.beta.sessions.create(
  agent: agent.id,
  environment_id: environment.id,
  async_tools: {type: "enabled"},
  vault_ids: [vault.id],   # GitHub MCP credential
  resources: [
    {
      type: "github_repository",
      url: "https://github.com/org/repo",
      mount_path: "/workspace/repo",
      authorization_token: "ghp_your_github_token"   # repository token
    }
  ]
)
```